A developer at a real-estate listings site built a home-made freeze policy for Claude Platform on AWS: deny `aws-external-anthropic:Create*`, `Update*` and `Delete*`. During a release freeze, a teammate still managed to add a workspace to the telemetry export.

The wildcards leave a gap. On telemetry destinations, the objects that export telemetry, adding and removing workspaces uses actions that begin with `Add` and `Remove`, so a policy denying those three wildcards still allows both changes. To block every write route under `/v1/organizations/telemetry_destinations`, the policy must deny these six actions in the `aws-external-anthropic` namespace:

- `CreateAccountTelemetryDestination`
- `UpdateAccountTelemetryDestination`
- `DeleteAccountTelemetryDestination`
- `TestAccountTelemetryDestination`
- `AddTelemetryDestinationWorkspace`
- `RemoveTelemetryDestinationWorkspace`

The test action is on the list because it authorizes a `POST` route, `/v1/organizations/telemetry_destinations/{id}/test`.